An electronics repair tool sends dense circuit schematics to Claude Haiku 4.5. Its developer wants more of the fine detail preserved and is searching for a header or setting that raises the image resolution.

On the Claude API, maximum image resolution is determined by the model, and each model belongs to one of two tiers. Each tier has a long-edge limit and a limit on visual tokens, the 28×28-pixel patches in which Claude processes images:

| Tier | Models | Max long edge | Max visual tokens |
| --- | --- | --- | --- |
| High-resolution | Claude 4.7 and later models | 2,576 px | 4,784 |
| Standard | All other models | 1,568 px | 1,568 |

Claude Haiku 4.5 is on the standard tier. Switching the request to a high-resolution model such as `claude-opus-5-6` is the whole change: support is automatic on those models and requires no beta header or client-side opt-in.